**Q: I have standard Claude Desktop and also use Claude Desktop on third-party (3P). Do they share one data folder? Where should I look for the 3P data?**

Claude Desktop on 3P keeps its application data in a directory of its own, separate from that of standard Claude Desktop:

| Platform | Application data |
| - | - |
| macOS | `~/Library/Application Support/Claude-3p/` |
| Windows | `%LOCALAPPDATA%\Claude-3p\` |
| Linux | `~/.config/Claude-3p/` |

The separation isn't total. A few locations in your home directory lie outside these directories, and standard Claude Desktop uses them too. On Windows with the MSIX installer, data can also be under `%LOCALAPPDATA%\Packages\Claude_pzs8sxrjxfjjc\LocalCache\`, so check there as well.